**`name` alone is an unsafe routing key for browser calls**

`name` on a `tool_use` block identifies a tool, but it may be ambiguous in a request that combines the Claude API's browser use tool (`browser_toolset_20260801`) with custom tools. One of your own tools can have the same name as a browser member. Route on `toolset_name` and `name` together. In Python, where `handle_browser_action` stands for your own dispatcher:

```python
if block.type == "tool_use" and block.toolset_name == "browser":
    content = handle_browser_action(block.name, block.input)
```

Calls for other tools go to their own handlers.